**Secrets you have to protect yourself in the Bash sandbox**

Everyday commands depend on npm, GitHub CLI, Git over HTTPS, Docker, and Kubernetes credentials, so Claude Code lets sandboxed shell commands read them. API keys kept in `~/.claude.json`, the macOS Keychain, environment variables, credentials saved in other locations, and Windows profile credentials on WSL2 get no default hiding either. Shielding a further file or an environment variable takes an entry that you add yourself, since none of these appear on the Bash sandbox's default hidden-credentials list (v2.1.341 or later, on macOS, Linux, and WSL2).